**The ordering rules of `messages`: where a system entry may stand**

A Claude API request usually carries operator instructions in its top-level `system` field. Some instructions only become known after the conversation has begun. For those, supported models accept a mid-conversation system message: an entry `{"role": "system", "content": "..."}` placed inside the `messages` array. It suits a mode switch, updated context, or state that the application injects dynamically. Its content is text-only.

Sending one requires no beta header, but it does require a model and a platform that support it. Claude Opus 5.5 and Claude Haiku 5.5 are among the supported models. Claude Sonnet 5 is not, and on Claude Sonnet 5 the operator instruction goes in top-level `system`.

Two neighbor rules govern the entry's position.

*What comes before.* The preceding entry must be a `role: "user"` message, or an `assistant` message that ends in server-tool use. An ordinary assistant reply does not qualify. The system entry also cannot be `messages[0]`, so the opening prompt of a conversation always belongs in top-level `system`.

*What comes after.* Either nothing follows, so the system message is the last entry, or an `assistant` turn follows.

Applied to role sequences:

| Sequence | Allowed? | Reason |
|---|---|---|
| user, system | Yes | Follows a user message and ends the array |
| user, system, assistant, user | Yes | An assistant turn follows it |
| user, assistant (ending in server-tool use), system | Yes | Permitted predecessor |
| system, user | No | It is `messages[0]` |
| user, assistant (plain text), system | No | The predecessor is neither permitted type |
| user, system, user | No | A user turn follows it |

The second row is what the first becomes as a conversation continues: Claude's reply lands after the system message, and the next user turn lands after that reply.